Amara's log shows step titles on some lines and bare identifiers on others, with nothing connecting them. The Claude Agent SDK splits this data: the `TaskCreate` call carries the title, and its result carries the ID. She stores each `TaskCreate` input in a pending map keyed by the `tool_use` block's `id`, then matches the later `tool_result` block by `tool_use_id`. A result with `is_error` or without `task.id` drops the entry. Otherwise the task is saved under `task.id` as `pending`. In TypeScript, with `pendingCreates` and `tasks` as her own maps:

```typescript
// TaskCreate tool_use block
pendingCreates.set(block.id, { subject: input.subject });

// tool_result block on a user message
const create = pendingCreates.get(block.tool_use_id);
if (!create) return;
pendingCreates.delete(block.tool_use_id);
if (block.is_error) return;
const out = message.tool_use_result as { task?: { id: string } };
if (!out?.task?.id) return;
tasks.set(out.task.id, { ...create, status: "pending" });
```

On models without the Task tools by default, she opts in with `CLAUDE_CODE_ENABLE_TODO_TOOLS=1` in `env`.